Anthropic's pre-built skills for Claude cover PDF, Word, Excel and PowerPoint creation; a skill is a reusable workflow that teaches Claude to complete a task in a repeatable way. Firms can also build their own. Simple skills are written in Markdown with no code, while more advanced ones can include executable scripts. Either kind is uploaded in Claude.ai settings (via the customize tab in both web and desktop), Claude Code or the API.